The Concentriq LS plugin for Claude, which connects Claude to pathology images in Concentriq LS, has six tools for folders, image sets and image set groups. Its Claude marketplace listing shows a `get_` tool and a `list_` tool for each of the three:

```
get_folder
list_folders
get_image_set
list_image_sets
get_image_set_group
list_image_set_groups
```

Each `get_` name is singular, and each `list_` name is plural.